**Q: Masjidbox plugin for Claude: what's bundled, and which host does it talk to?**

A: Two components come with it, one called Masjidbox and one called Masjidbox Docs. Both connect to the same host, mcp.masjidbox.com, so the docs component does not use a separate address. The plugin as a whole finds a masjid (mosque) and reads its prayer times, jumu'ah times, details or donation campaign, and it also lets developers search the Masjidbox API docs from their editor. It is read-only and requires no account.